**Trim, defer, make access efficient**

Trim, defer and make access efficient are the three approaches to sending fewer input tokens to the Claude API. Trimming removes what the task doesn't use. Deferring keeps context out of the prompt until the model needs it. Efficient access gives the model a narrower way to reach large context, such as a tool that returns only the needed pages. All three carry a tradeoff: each can add an extra call or more tokens downstream. An eval that measures latency and accuracy should decide which input shape to keep.